Sometimes Lena's Claude Code mod adds its line to the transcript and sometimes nothing appears. She has been guessing at the cause by restarting sessions.

The answer is in the value that `$.ui.place` returns. That call, available from Claude Code v2.1.314, adds a row, which is a line a mod puts in the terminal transcript. When the terminal draws the row, the call resolves with `{ isPlaced: true, requestId }`. In any other case `isPlaced` is `false`, and `reason` explains it with text such as `no attached surface draws placed rows yet`. Hitting the limit on how many rows one mod can have at a time is one possible cause.

```javascript
on('command.run', { command: 'build-status' }, async ($) => {
  const placed = await $.ui.place({ id: 'build-status' })
  return placed.isPlaced ? {} : { text: placed.reason }
})
```

With this change her command reports why the row is missing.